Priya builds timelines for a newsroom and worries that a required end-date field will push a model to fill in a year that none of her articles contain. The entity summarization prompt in the Claude Cookbook knowledge graph guide (Python, `claude-sonnet-5-5`) addresses this with two instructions. It says "Do not invent facts not supported by the excerpts", and it lets the time range use "unknown" or "ongoing" instead of a YYYY or YYYY-MM value.

The guide's sample run on Apollo-era Wikipedia summaries shows the effect. Claude Sonnet 5.5 gave the Apollo program the range "1960 – unknown" and wrote that the sources do not state an exact end date. For John F. Kennedy Space Center it returned "1968 – ongoing". Priya can copy both instructions into her prompt and keep the date fields as strings so these placeholder words are valid values.